Inside a parking-meter company's monorepo sit C firmware, a Go gateway, a Java billing service, a Rust simulator and a PHP admin panel. The lead engineer wants one agent to compile and test all five, and has started a long bootstrap script for compilers. Claude Managed Agents (beta) removes most of that work in `cloud` environments, whose sandboxes are Linux containers on Anthropic-managed infrastructure. Beyond Python, Node.js and Ruby, they contain:

| Language | Version | Tooling |
| --- | --- | --- |
| C/C++ | GCC 13 and Clang | make, CMake, Ninja |
| Go | 1.27 | Go modules |
| Java | OpenJDK 21 | Maven, Gradle |
| Rust | Stable toolchain (rustup) | Cargo |
| PHP | 8.3 | Composer |

The engineer's remaining task is to compare these versions with what each component expects. None of this carries over to self-hosted sandboxes, which have whatever the worker provides.